Other websites shouldn't be able to display your connector's approval step inside a frame, and the click that grants access should reach your authorization server as a `POST` form with a session-bound token. That token comes from your cross-site request forgery (CSRF) protection. These two requirements apply to the permission screen, the page on which a person allows an OAuth client such as Claude to access their account with you, in the beta flow for signing up with Claude from a connector.